Greta is loading her furniture retailer's messages from Anthropic into a database for the first time. She wants the history in chronological order with as few requests as possible, but each call gives her 20 items with the most recent on top.

Those are the defaults of List Review Notices (`GET /v1/compliance/review/notices`), part of the beta Compliance API on the Claude API. Two query parameters change them. `limit` sets the number of notices per page, from 1 to 100, and defaults to 20. `order` sorts by `created_at` and then by `id`; it takes `asc` for oldest first or `desc` for newest first, which is the default.

```bash
curl -G https://api.anthropic.com/v1/compliance/review/notices \
    -d limit=100 \
    -d order=asc \
    -H 'anthropic-version: 2026-10-21' \
    -H "Authorization: Bearer $ANTHROPIC_API_KEY"
```

This request returns up to 100 notices, oldest first.